Fatima runs the build pipelines for a team that keeps its code on GitLab. Her developers want Claude's feedback on every merge request, but the managed Code Review feature covers only repositories hosted on GitHub, for Team and Enterprise organizations.

The option for her is running Claude in the team's own CI, the automated pipeline attached to the repository. It works with GitLab CI/CD or with GitHub Actions. The pipeline's events start the review, such as every merge request on GitLab or every pull request on GitHub, and the review runs on the team's own CI runners.

This route is open to anyone with a Claude API key or cloud provider credentials, on GitHub or GitLab. Fatima already has a Claude API key, so she uses GitLab CI/CD and picks merge requests as the event that starts a review.